**Briefing memo: what changes when the parent organization enables the Compliance API**

To the owner of our Claude Enterprise parent organization: one of our linked Claude Console organizations uses Enterprise Frontier Safeguards (EFS). The parent organization centralizes identity for the workload organizations beneath it, which are called linked organizations. This memo compares the current state with the state after you enable the Compliance API for the parent.

*Current state.* The Compliance API switched on for that Console organization when it accepted the EFS and Enterprise Data Controls terms, and its activity has been recorded since then. The change stayed local: neither the parent nor the other linked organizations were affected. The Console organization has no way to turn the Compliance API off itself.

With the parent's Compliance API off, its access is narrow. A credential restricted to that organization can call only these endpoints:

- `GET /v1/compliance/activities` for the Activity Feed, including Access Transparency events
- everything under `/v1/compliance/transparency_log/` for the Transparency log
- everything under `/v1/compliance/review/cases` and `/v1/compliance/review/notices` for Safety Cases and Safety Notices
- `GET /v1/compliance/review/items/{item_id}` for flagged messages

Any other endpoint, such as those for users, groups, roles, chats, files and projects, fails. A Console Admin API key receives a 403, since that key type can't hold the scopes involved. A key that does hold the right scopes receives the 400 error "Compliance API not enabled".

The feed also has a gap. Activities owned by the parent, such as member sign-ins and group changes, go unrecorded.

*After you enable it.* Activity recording begins for every linked organization. A key for the parent organization also becomes able to read the EFS organization's activities, and that access reaches back to activities recorded before you enabled it.